Finding out which prompt engineering techniques suit your particular use case for Claude calls for a systematic process. Each edit to the prompt is made alone and its impact is evaluated, after which you either retain the edit or move to another approach. Claude Academy's course Claude with Google Cloud's Vertex AI sums up this practice as making one change at a time.